Trouble with long prompts, or a loss of coherence deep into an extended conversation, can come from a language model having little room to look back at earlier text. That room is the context window. Models with more of it can take in and answer longer, more complicated input, while models with less might be constrained. The principle applies to language models generally, not only to Claude.